**Running the Anthropic Terraform provider's tests against real cloud resources**

To exercise the Anthropic Terraform provider with tests that touch real resources in the cloud, a contributor has to opt in, since those tests could incur fees and `scripts/test` skips them by default. These are the acceptance tests of anthropics/terraform-provider-anthropic, and the switch that enables them is an environment variable named `TF_ACC`:

```sh
$ TF_ACC=1 scripts/test
```